A freelance environment artist named Teo has a chore list for an inherited Blender project: figure out a tangled modifier stack, apply the same change to dozens of props, remove leftover data nobody uses, and add a small custom tool for a repetitive step. He was planning to spend the weekend clicking through it.

Every item on that list suits the Blender connector, which links Claude Desktop to the scene open in Blender through Blender's Python API. Once it is connected, Claude can read and explain a complex node or modifier setup, batch-apply changes across many objects, clean out unused data, and write Python that adds new tools to Blender's interface. Teo describes each job in plain words, and the results reach the disk when he saves in Blender. Blender must run on the same machine as Claude Desktop.